**Adding a directory near an excluded path in srt on Windows**

Whether an extra profile directory can be made readable to the sandbox depends on where it sits. If an excluded path is somewhere below it, the directory is accepted and its children receive access one at a time. If it is itself excluded or sits within an excluded path, the request is turned down, and so is any request for the temporary directory or its contents. These are the inclusion rules (`profileInclude`, `--include`) of the profile grant in Anthropic Sandbox Runtime on Windows (alpha).